# Troubleshooting: a background task in Claude Code stopped on its own

A background task is a Bash command that Claude Code runs asynchronously while you keep working. If one ended without your stopping it, check these causes.

**Claude Code exited.** Background tasks are cleaned up automatically at exit. On macOS and Linux, processes that detached from the task's shell, such as those launched under `setsid` or `timeout`, are stopped too, and the same happens when you stop a task from `/tasks`. To keep tasks alive, background the session instead of exiting; they continue in the background session.

**The task printed too much.** Output beyond 5GB triggers automatic termination. Look in stderr for a note that gives this reason.

**The machine ran short of memory (macOS and Linux).** When the operating system reports critical memory pressure, Claude Code stops running background tasks, but only if the session has been idle for at least 30 minutes and no turn or subagent is running. The debug log records why tasks were stopped, or why a pressure event left them running. Set `CLAUDE_CODE_DISABLE_BG_SHELL_PRESSURE_REAP` to `1` to turn these stops off.

**The session was unattended.** In a `-p` run or a cloud session, Claude Code stops a background command at its time limit. A time limit cannot be the cause in a local session that you work in from a terminal, the desktop app or the VS Code extension, because background commands there have none.

**A foreground subagent started it.** Such a command ends together with the subagent's run. It makes no difference whether that run finished, failed or was interrupted.